**Update User Profile (Claude API, beta)**

Update User Profile is the Claude API endpoint for editing an existing user profile, a record of an entity that a platform serves through the API. It is listed in the beta part of the API reference and is called as follows:

```
POST /v1/user_profiles/{user_profile_id}
```

The update is partial. The endpoint changes the details included in the request body, and every field that the request does not send keeps its stored value.